**Asking users to approve a shorter list**

When Luis's data analysts first connect Claude to GitHub, the authorization page asks for three kinds of access, and he would like to drop the one that his team doesn't use. They run Claude Desktop on third-party inference with the local GitHub connector and a registered OAuth app.

The optional `scope` field of the `managedMcpServers` entry controls this. It lists the OAuth scopes to request at sign-in, separated by spaces, and defaults to `repo read:org read:user`. Luis trims it:

```json
{
  "name": "GitHub",
  "server": "github",
  "clientId": "OAUTH_APP_CLIENT_ID",
  "scope": "repo read:org"
}
```

The field requires `clientId`, and it is ignored when that client ID belongs to a GitHub App. Luis sets it through exported JSON or a device-management tool, because the in-app GitHub form doesn't offer it.